People who keep legal matters in LawY and want to reach those matters, along with the documents inside them, from within Claude can use a plugin made for that purpose. It appears in the Claude marketplace under the name LawY, and its listing carries the description "Efficiently work with your legal matters and documents from within Claude."